**Where am I supposed to save the ethical commitments from the AI Fluency for K-12 Educators course? New file?**

No new file is needed. In this Claude Academy course, the commitments you draft in the ethics lesson go into your context document from The 4D Framework lesson. You add three statements to it, written in your own words: the decisions you will not delegate to AI, the ways AI is useful to you or your students without worsening the ethical concern you chose, and what you will do when you're unsure whether an AI use is ethical. The course also asks you to return to these commitments as your students, context and tools change.